What effects do AI systems have in the real world, and how do people use Anthropic's products? Anthropic looks for answers by analyzing data in an aggregated, privacy-preserving way, so that user privacy and the confidentiality of sensitive information are maintained while it studies these questions. A named instance of that approach is Clio, Anthropic's system for understanding trends and behaviors in product use.